**Q: With every event log I've used, anything earlier than my cursor is already visible. Same guarantee in Managed Agents?**

Don't count on it in a Claude Managed Agents (beta) session that uses async tools. An event can become readable later than an event that follows it. Say your client read a thread up to some event and then lost its connection. An earlier event, such as a custom tool call that needs your result, might have become readable only afterward. Resuming from the last event that you read would skip it. When you reconnect, list the session's threads and read the events of each thread from the start.